A church volunteer keeps the weekly bulletin in a document tool that has an assistant built on Claude Opus 5.6 with an editing tool. She types "can you suggest some changes to the announcements?" and expects a cleaner page. She gets a tidy list of ideas, and the document is untouched. The tool's developer files it as a bug.

The behavior follows from the wording. Claude's latest models, Claude Opus 5.6 among them, are trained for precise instruction following. Given "can you suggest some changes," Claude will sometimes provide suggestions and stop, even when the person meant for the changes to be made.

These models benefit from explicit direction to act or to use a specific tool. The developer rewrites the app's quick-action button so that it sends a direct instruction to edit the announcements with the editing tool.